**Q: How should I write prompts for the Ralph Loop plugin? My first try was basically "build this and make it good."**

The README of the Ralph Loop plugin for Claude Code names four prompt-writing best practices: clear completion criteria, incremental goals, self-correction and escape hatches. Your attempt runs into the first one, since the README's bad example is "Build a todo API and make it good." Its better version lists conditions that can be checked and ends with the completion promise, the phrase that signals the task is done:

```markdown
Build a REST API for todos.

When complete:
- All CRUD endpoints working
- Input validation in place
- Tests passing (coverage > 80%)
- README with API docs
- Output: <promise>COMPLETE</promise>
```